The inference warning in Enterprise Frontier Safeguards (EFS) applies when a customer holds the bucket and also sends requests. Such a customer might infer text that the platform, the business serving them with Claude, adds to those requests. This can happen with no Safety Case, the item the customer's team reviews. The exposed text includes the system prompt, tool definitions, and tool results, and the platform should keep secrets out of all of it.